**The `fallback_message` entry in `usage.iterations`**

A `fallback_message` entry in `usage.iterations` shows that a fallback model wrote a Claude API response. On a message thread (beta) that sends `fallbacks` for server-side fallback, look for it after every response, but only once you have checked `stop_reason` for `"refusal"` or `"schema_enforcement_failed"`, which have their own recovery procedures. When streaming, read the entry from the final `message_delta` event. If no such entry exists, continue the thread from the response `id` in the usual way.